Gwen checks valuation workbooks for a family office, and her first question about any typed-in number is where it came from. Models built under the dcf-model skill, which Anthropic publishes in its anthropics/financial-services repository, are meant to answer that inside the cell. The skill requires Claude to give every hardcoded value a cell comment in the format "Source: [System/Document], [Date], [Reference], [URL if applicable]". Its examples cover the usual inputs to a discounted cash flow model:

```csv
Item,Source Comment
Stock price,Source: Market data script 2025-10-12 Close price
Shares outstanding,Source: 10-K FY2024 Page 45 Note 12
Historical revenue,Source: 10-K FY2024 Page 32 Consolidated Statements
Beta,Source: Market data script 2025-10-12 5-year monthly beta
Consensus estimates,Source: Management guidance Q3 2024 earnings call
```

Without such comments, the skill says, the origin of the data can't be verified and the model is not audit-ready.